**Opening a session while npm replaces the binary**

An npm installation of Claude Code has its binary swapped out whenever `npm install -g @anthropic-ai/claude-code` runs, either by hand or through the auto-updater. That window is the usual reason Claude Code can't execute itself to launch the background service that background sessions depend on. From agent view, the failure reads `Couldn't start the background service: spawn background service: EACCES: permission denied, posix_spawn`, followed by the binary's path. After `/background` or `claude --bg`, that `EACCES` reason sits within the parentheses of `Couldn't reach the background service (...)`.